**The `model` field inside `compaction_control`**

Inside `compaction_control`, the optional `model` field chooses which model writes the summary that replaces the conversation history. Left out, it defaults to the main model of the Anthropic Python SDK tool runner (SDK 0.74.1 or later), per the Claude Cookbook tutorial of November 24, 2025. Below, `SUMMARY_MODEL` is a variable holding the summarization model's name.

```python
runner = client.beta.messages.tool_runner(
    model=MODEL,
    max_tokens=4096,
    tools=tools,
    messages=messages,
    compaction_control={"enabled": True, "model": SUMMARY_MODEL},
)
```

Opus 4.6 users are generally advised to use server-side compaction.